**What's wrong with a forecast carried to two decimal places?**

Anthropic's data plugin (in the anthropics/knowledge-work-plugins repository) treats it as a risk of false precision, which means stating a number more exactly than the evidence supports. The plugin's statistical-analysis skill raises the point under the heading "Anchoring on Specific Numbers" and tells Claude to be wary of it. Its example is the illustrative forecast "Churn will be 4.73% next quarter", a sentence that implies more certainty than is warranted. The remedies that the skill offers are to prefer a range over a single figure and to round appropriately.